An agent attempt cut short by its per-turn token limit almost always failed in Anthropic's tests on internal repository tasks. Twenty of 226 such attempts passed for Claude Fable 5.2, nine of 117 for Claude Fable 5.1, and one of 66 for Claude Opus 5.5. The limit that stopped all of these attempts was an output cap of 16,384 tokens.